At a property-management company, Claude is connected to two outside servers, one for maintenance tickets and one for leases. Both offer an action called `search`. Operations lead Hana sees only "search" in the logs and cannot tell which system was queried.

The Claude API's beta Messages response (`POST /v1/messages`) records this in a content block of type `mcp_tool_use`, which describes a call to a tool on an MCP server. The block has four fields besides its type: `id` (a string), `input` (a map holding the call's input), `name` (the name of the MCP tool) and `server_name` (a string).

```json
{
  "type": "mcp_tool_use",
  "id": "<id>",
  "name": "search",
  "server_name": "leases",
  "input": {"query": "unit 4B"}
}
```

Hana's developer changes the log line to print `server_name` together with `name`, so the entry reads "leases / search" and the two servers stop being confused.